**Q: I run my own loop around `client.beta.messages.create()` for desktop control. When one action fails I break out and ignore the remaining ones, since they never ran. That's fine, isn't it?**

Skipping them is correct, but leaving them unanswered is not. In a manual loop for the computer toolset (`computer_toolset_20260801`, beta) in the Anthropic TypeScript SDK, a `tool_use` block that you skip after an earlier failure still needs a result. Keep iterating over the turn's computer calls, and give each skipped one an error result that carries its id and toolset name. Here `use` is the skipped block and `results` is the array of tool results you are building:

```ts
const { id: tool_use_id, toolset_name } = use;
results.push({
  type: 'tool_result',
  tool_use_id,
  toolset_name,
  is_error: true,
  content: 'Not executed: an earlier computer action in this turn failed.',
});
```